Google Docs is a listing found among the plugins in the Claude marketplace, at claude.com/marketplace/plugins/google-docs. It connects Google Docs to Claude, and once the connection is in place Claude can read a user's documents and edit them. The listing carries the tagline "Edit, comment on, and summarize your documents" and offers an "Add to Claude" button for setting it up.